**How to enable Salesforce in Claude as a Claude admin**

This procedure is the Claude-side part of setting up Salesforce in Claude, the Salesforce-built plugin that is in beta on paid plans for organizations Salesforce has approved. Start it after your Salesforce admin has requested access and finished the setup instructions in the acceptance email. You must hold Primary Owner or Owner access in the Claude organization for both tasks below.

**Task 1: decide how the plugin is distributed**

1. Find Salesforce Marketplace.
2. For the groups that should use the plugin, pick an installation preference. The options are installed by default, available for install, or required.

**Task 2: configure the Salesforce MCP connector**

MCP (Model Context Protocol) is the open standard behind this connection, and the Salesforce end has to be ready first.

1. Ask your Salesforce admin to turn on the Salesforce MCP server by following Salesforce's setup guide.
2. Collect two values from that admin: the consumer key and the consumer secret of the External Client App.
3. In Claude, open **Organization settings > Connectors** and select "Salesforce (Beta)".
4. Fill in the two fields and save.

Salesforce and Claude use different names for the same values, so match them as follows:

| Value from Salesforce | Field in Claude |
|---|---|
| Consumer key | OAuth client ID |
| Consumer secret | OAuth client secret |

Once both tasks are finished, members of the organization can turn on the plugin and use it.